**503 from Set Connector Request Block: did everything roll back?**

*I've integrated plenty of admin APIs and normally treat a 5xx as "nothing happened." Can I assume that here?*

You can't with this endpoint. Set Connector Request Block (`POST /v1/organizations/connector_request_blocks/{directory_connector_id}`), in the Claude API's beta Connectors API for Claude Enterprise organizations, does its work in steps, and each step takes effect on its own. A `503` means the call may have stopped part of the way. Members who were waiting on the connector and were denied before the failure stay denied, and no block was recorded. Repeating the same call finishes the job. If the connector directory has stopped showing the connector by then, the repeat returns `404`, and you set the block by denying its Connector Request with `block`.